A tutoring platform grades long assignments in the background and lets the Claude Messages API choose backup models when a request is refused. The developer sets:

```json
"fallbacks": "default"
```

Occasionally a refusal still reaches the app with no backup model having answered.

The explanation lies in how server-side fallback treats async tools. For a request that includes the wait tool, a running result (for a call in progress), or a late result (sent afterward), `fallbacks: "default"` makes the API pass over any fallback model that doesn't support async tools. When no fallback model remains for the category of the refusal, the refusal stands.

An explicit list behaves differently: an unsupported model listed in `fallbacks` causes a 400 error. With the default setting, the tutoring platform needs its own handling for a refusal that comes through.